**To debug a bad response, I want to paste the production prompt into playground in the Claude Console. Still under our Legacy ZDR arrangement?**

It leaves the arrangement the moment you run it there. Legacy zero data retention (Legacy ZDR) excludes any usage in the Claude Console, and playground is named as part of that exclusion. Your organization having ZDR enabled does not change this. What Legacy ZDR does cover is the Claude Messages and Token Counting APIs, for features that the feature eligibility table lists as eligible. If you want the debugging run to stay covered, reproduce the problem by sending the prompt to `/v1/messages` from your own back end, using only eligible features.